**Sign-in callback rejected because of its referrer**

During gateway sign-in through an external identity provider, Claude Desktop on 3P accepts the authorization URL's host as the referrer of the callback and can reject a callback that arrives from a different host. Check the app log, which records the hostname that was refused. Add it to `additionalRedirectReferrerHosts` in `inferenceGatewayOidc`, separating multiple hostnames with spaces. That parent key is deprecated, though it continues to work.

```json
"inferenceGatewayOidc": {
  "clientId": "<client-id>",
  "issuer": "<issuer>",
  "additionalRedirectReferrerHosts": "<host-from-log>"
}
```